**Exact string for allowing or matching a tool from my Claude Code plugin's MCP server?**

The pattern is `mcp__plugin_<plugin>_<server>__<tool>`. Suppose the plugin is `my-plugin`, its MCP server is `db`, and that server offers a tool called `query`. Claude Code names that tool:

```text
mcp__plugin_my-plugin_db__query
```

Watch the underscores: two follow `mcp`, single ones separate `plugin`, the plugin name and the server name, and two come before the tool name. Write this full string in permission rules and in a hook's `matcher`. A matcher containing only the server name never fires. The colon form that `/mcp` displays, `plugin:my-plugin:db`, names the server itself and is a different identifier from the tool name.